# Decision guide: an MCP server failed its first connection in Claude Code

Whether Claude Code retries an MCP server that fails to connect the first time depends on the server's transport and on the kind of error. Work through the questions in order.

**Which transport does the server use?**

* *HTTP or SSE*: automatic retries are possible, so go to the next question.
* *WebSocket*: the first connection gets no automatic retries. In an interactive terminal session, open the server's menu in `/mcp` and select **Reconnect**.
* *stdio*: the first-connection retries don't apply either. An interactive session marks the server as failed, and **Reconnect** in the same menu starts it again.

**Was the error transient?**

A 5xx response, a refused connection, and a timeout all count as transient. Claude Code retries an HTTP or SSE server up to three times after such an error and marks it as failed if the connection still doesn't succeed.

**Was it an authentication or not-found error?**

Claude Code doesn't retry these, since only a configuration change resolves them. Fix the configuration instead of waiting. One exception exists. If a `headersHelper`, a helper that Claude Code runs to obtain request headers, is the server's only source of the `Authorization` header, Claude Code does retry an authentication error. It runs the helper anew on every attempt, so a fresh credential may succeed.

**Did the server time out while starting?**

Give it longer by raising the `MCP_TIMEOUT` environment variable. The unit is milliseconds, so this command allows 120 seconds:

```bash
MCP_TIMEOUT=120000 claude
```